**EKS token exchange fails: check the audience**

When an EKS pod's Workload Identity Federation exchange with the Claude API fails, look first at the projected token's `aud` claim, since a mismatch with the federation rule is the leading cause on the EKS side. The token injected by IAM roles for service accounts (IRSA) at `AWS_WEB_IDENTITY_TOKEN_FILE` carries `aud: sts.amazonaws.com` and serves AWS API calls, not this exchange. Project a second service-account token at its own path, configured with `audience: https://api.anthropic.com`.